# Decision guide: which error does a bad model string get in Claude Code?

Claude Code treats an invalid model string differently depending on where the switch comes from and which provider serves the session. Find the row that matches your setup.

| Situation | Strings rejected | Error |
| :- | :- | :- |
| Agent SDK or an app, on the Anthropic API | Only strings that can't be a model ID, such as a display name or an empty string | "is not a recognized model id" |
| Pick from a Remote Control device (checked locally, v2.1.260 or later) | Anything other than a model alias, a model that Claude Code lists or you configured, or an ID starting with `claude-` | "is not a recognized model id" |
| Any provider other than the Anthropic API, or a gateway or custom `ANTHROPIC_BASE_URL` | Only an empty string | "is not a recognized model id" |
| `/model <name>` | A name that can't be a model ID at all, such as one with spaces | `Model '...' not found` |

A typo such as `claud-sonnet-5` fails the Remote Control check. Versions before v2.1.260 applied an unrecognized Remote Control pick, which then failed on the next request.

Passing the model-ID check doesn't rule out the unrecognized-model diagnostic line, which Claude Code can write at request time on every provider.

Both errors can suggest a replacement:

* "Is not a recognized model id" ends with the nearest alias or ID. The display name `Sonnet 5`, echoed as `Sonnet5`, draws `Did you mean 'claude-sonnet-5'?`. With no near match, the ending is `Run /model to see available models.`, or `Switch to a different model.` when the Desktop app started the session.
* `Model '...' not found` may add `Try '...' instead` on providers that have provider-specific model IDs. The suggestion is that provider's ID for a fallback model.